# Worked example: serving Claude Code plugins to designers without GitHub accounts

Priya maintains a Claude Code plugin marketplace. Her company's designers have neither GitHub accounts nor SSH keys, so she publishes the catalog at a URL:

```text
/plugin marketplace add https://plugins.example.com/marketplace.json
```

Everyone adds it successfully. A shared directory with read access would have worked as well. The installs go differently, because each plugin comes from its own entry's source.

**`code-formatter`** points at a private `github` repository and fails for all designers. Claude Code fetches it with non-interactive `git`, and their machines hold no credentials. Priya switches the entry to an `archive` source, a zip downloaded over HTTPS that requires only network access to its URL, with no account and no `git`. She pins it with `sha256` so that Claude Code rejects an altered download.

**`icon-helper`** is a `git-subdir` source with an `https://` URL to a public repository. Claude Code clones it over HTTPS with no credentials, as it would a public `url` source given that way, so nothing changes.

**`palette-check`** is a public `github` source. Priya's shell test with `claude plugin install` on a keyless machine passes, printing `SSH not configured, cloning via HTTPS`. The designers use `/plugin` inside a session, where installs and updates don't fall back, and theirs fail. She adds `CLAUDE_CODE_PLUGIN_PREFER_HTTPS=1` to the setup notes.

**An alternative.** On a Team or Enterprise plan, Priya could also distribute a repository-hosted marketplace through the Marketplaces tab or page in Organization settings on claude.ai. That organization sync uses the organization's GitHub or GitLab connection, not the designers' git credentials, though it accepts only some source types and, on github.com and gitlab.com, only a private or internal repository.